# Questions and Answers Before Trying a Remote MCP Server in Claude

**Do remote MCP servers only work with Claude?**
No. Remote Model Context Protocol (MCP) servers, which are hosted on the internet, are supported by many MCP clients, and Claude is one of them. Claude's way of connecting is called a Custom Connector. The ideas involved apply broadly to other MCP-compatible clients.

**What kinds of projects suit a remote server?**
Three stand out. Remote servers are ideal for AI applications that run on the web, for integrations where ease of use matters most, and for services that depend on server-side processing or authentication.

**Is there a server I can practice with?**
Yes. An example remote server exists for trying out the Custom Connector flow in Claude Desktop or Claude in the browser:

```text
https://example-server.modelcontextprotocol.io/mcp
```

**Where does the URL for a real server come from?**
The server's developer or administrator should provide it.

**How much of the address do I have to enter?**
All of it. Claude's dialog expects the complete URL, with the `https://` protocol at the front and any necessary path components at the end. In the example address above, the path component is `/mcp`, and it belongs in what you paste along with the protocol and host name.

**Can I connect to more than one server?**
Claude can be connected to multiple remote MCP servers at the same time. Verify each server's authenticity first, connect only to trusted sources, and remove connectors that you no longer use.